`closing-checklist.yaml` feeds the integration-management skill when that skill initializes a post-closing tracker. The skill belongs to the corporate-legal plugin in Anthropic's claude-for-legal repository, and it has Claude read the file, if it exists, at this path:

```
~/.claude/plugins/config/claude-for-legal/corporate-legal/deals/[code]/closing-checklist.yaml
```

Any item marked as post-closing becomes a Day 1 or Day 30 workplan item, and it keeps the status it had in the closing checklist.